The `availableModels` allowlist, which administrators set to restrict model selection in Claude Code, is checked at two moments in a cloud session. During the session, a model switch is rejected when the requested model is excluded by the allowlist. At the start, the server rejects a request to begin a cloud session at claude.ai/code or from the Desktop app on an excluded model, provided that the `availableModels` list in the organization's server-managed settings is non-empty.